**Where the arguments appear when Claude is forced to call a tool**

Scores of 0.95 positive, 0.02 negative and 0.03 neutral are what Claude Haiku 5.5 (`claude-haiku-5-5`) produced for "Holy cow, I just made the most incredible meal!" when a Claude API request set `tool_choice={"type": "tool", "name": "print_sentiment_scores"}`. The model supplied those values itself as the tool's arguments: `{'positive_score': 0.95, 'negative_score': 0.02, 'neutral_score': 0.03}`. They arrived in the `input` field, beside the tool's `name`, of a content block of type `tool_use`, and the response ended with `stop_reason='tool_use'`. The same forced request fails with a 400 on Claude Opus 5.5, Claude Sonnet 5.5 and Claude Fable 5.1.